`lasts: "transcript"` is an option of `$.state.set`, added for mods (plugin code that extends Claude Code) in version 2.1.333. A value set with it behaves in three ways: it comes back on resume and fork, it follows a rewind, and it survives compaction.

```
lasts: "transcript"
```